A product manager at a wireless router company wonders whether anything besides actual patents hints at trouble ahead. The fto-triage skill, a first look at potentially blocking patents in the ip-legal plugin of Anthropic's claude-for-legal repository, has Claude sweep four supplementary signals, if they are available and the user allows:

- Competitor patent filings around the product area.
- Known targeting of the technology class by non-practicing entities (NPEs), such as network-coding NPEs in the Eastern District of Texas, Delaware or the Western District of Texas.
- Standards-essential declarations (IEEE, ETSI, 3GPP), if the product touches a relevant standard.
- Reported litigation in the technology space (CourtListener / RECAP, Unified Patents, Lex Machina).

These do not substitute for a search. Each is a reason to look harder rather than a patent hit, so Claude marks it in the output as a signal, never as an identified patent.